**Choosing a name for an additional Claude Enterprise MCP tunnel stack install**

Start with one question: is there already an install called `mcp-tunnel`? If so, don't touch it and don't reuse its name, since a second install under that name can replace the stack that is running. Pick a different name, for example `mcp-tunnel-3`. Wherever a step or command says `mcp-tunnel`, substitute the new name, both during setup and in later work. The substitution applies to the new install alone.

Next, decide where the name goes according to your deployment tool.

**If you deploy with Helm,** the name serves as both the release name and the namespace, and the Secret that holds the certificates ends up with that name too. Do the work in a fresh directory, which leaves the existing install's `values.yaml` and `rendered.yaml` in place. The release name should still contain the string `mcp-tunnel`. When it doesn't, the names of the Deployment, Secret and Job begin with `<release-name>-mcp-tunnel`, and the commands in Anthropic's MCP tunnel instructions fail to locate them. A release called `mcp-tunnel-3` meets the rule, while one called `edge` would yield names starting with `edge-mcp-tunnel`.

**If you deploy with Argo CD,** give the name to the Application and to the Application's namespace.

**If you deploy with Docker Compose,** apply the name to the deployment directory, meaning the one that contains `docker-compose.yaml`. Compose derives a project's name from its directory, which is why the directory is the place to set it.